**Older Claude models on Amazon Bedrock: no Rust release to pin**

A developer running Claude 4.6 or an earlier model on Amazon Bedrock might plan to pin an older version of the `anthropic` crate. The Rust SDK has no such release. The fix is applied per call instead, by adding a header whose value depends on the module in use. With `bedrock_mantle`, add `.header("anthropic-version", "2023-06-01")`. Otherwise, add `.header("anthropic-version", "bedrock-2023-05-31")` to the call.